Google Drive gets its own set of search tips in Tribe AI's Brand Voice plugin. Shared drives come first on the list, since brand materials often live in team-wide shared drives. Recently modified brand documents point to the latest version, and searching by owner, specifically marketing team members, surfaces brand-owned content. The discover-brand skill also checks Google Docs and Slides, common formats for living brand documents, and looks for Slides presentations with brand overview decks.